**Frequently asked questions: what changes when Claude Sonnet 4.6 requests move to Claude Sonnet 5**

*Do existing prompts have to be rewritten?*
Usually they can stay. Claude Sonnet 5 performs well out of the box on prompts written for Claude Sonnet 4.6, and it is particularly strong at coding and agentic tasks.

*Why do answers vary so much in length?*
Claude Sonnet 5 has no fixed verbosity. It sizes each response to how complex the task is, so a simple lookup usually gets a short reply and an open-ended analysis usually gets a long one. A product that relies on a particular style or length might need its prompts tuned.

*Our requests never mention thinking. Why is the model thinking?*
Adaptive thinking is the default on Claude Sonnet 5, so a Claude API request with no `thinking` field runs with it. Claude Sonnet 4.6 ran that same request without thinking. To switch thinking off completely, send:

```text
thinking: {type: "disabled"}
```

*Can we still set a thinking budget by hand?*
No. Manual extended thinking, written as `thinking: {type: "enabled", budget_tokens: N}`, was deprecated on Claude Sonnet 4.6 and has been removed. Claude Sonnet 5 answers such a request with a 400 error. The replacement is adaptive thinking combined with the effort parameter, which trades intelligence against token spend.

*Will the same text use the same number of tokens?*
It will use more. Claude Sonnet 5 has a new tokenizer that yields approximately 30 percent more tokens for identical text, and the exact increase depends on the content and the shape of the workload. A `max_tokens` limit that was tuned for Claude Sonnet 4.6 might therefore cut off equivalent output.